A plant setting up Anthropic's Claude for Manufacturing plugin does not need every answer ready, because "I'd have to ask" counts as a complete reply and open questions are put off for later. Setup covers system reachability, the scheduled-export folder and the identity of each file in it, shifts and where the production day begins, and local vocabulary. What remains missing is handed back alongside the skills it restricts. Saying "get started", "we added a plant" or "reconfigure" invokes the skill responsible, `onboarding`. The plugin is a reference implementation kept in the claude-plugins-official repository.